**Questions and answers: whom OffDeal serves and where it planned to go**

These answers draw on Anthropic's customer case study of OffDeal, an AI-native investment bank whose agent, Archie, is built on the Claude Agent SDK.

*Which businesses does OffDeal serve?*
Its clients are founder-led businesses making $1 to $20 million in annual profit, described as the largest segment of the market by deal count but historically the least served.

*What had changed for those businesses after a year?*
According to the case study, companies that historically couldn't attract investment banking coverage now receive a process as rigorous as the one once reserved for much larger transactions, from buyer sourcing to deal execution.

*Did the size of OffDeal's deals change?*
Yes. In 2026, its average deal size rose to over $20M, up from $11M.

*How quickly can the firm ship a new capability?*
Almost overnight, by the case study's account. The team prototypes in Claude Code and then pushes the work to production. The move is fast because both environments run on the same SDK, the Claude Agent SDK, which is a collection of tools for building agents on top of Claude Code.

*Which services did OffDeal plan to add?*
When the case study was written, the firm focused on sell-side M&A, which means advising businesses that are selling. It planned three additions: buy-side advisory, capital raises and debt origination. These were plans rather than existing services, and they formed part of OffDeal's work toward becoming a full-service investment bank.